**Finding the documentation for Anthropic's API**

Someone who asks where Anthropic keeps its API documentation needs one web address: https://docs.claude.com/en/api/overview. That link leads to the API overview, hosted on the docs.claude.com domain. The site behind the address is called Claude Docs, and it is the place to visit for written material on the Claude API, the application programming interface offered by Anthropic.